Developers building AI-enabled products, services or agents on the Claude API have three layers available from Anthropic. For authorization, governance and observability when deploying and managing agents organization-wide, there is the layer called the operating system. For shipping production-grade agents there are harnesses and infrastructure, which include Claude Managed Agents. For full control over every layer there are primitives, building blocks such as the Messages API and tools. Together the three make up Claude Platform.